Picture a developer who sends the `resumption-2026-10-08` beta header to Claude Models on Google Cloud (Anthropic managed), changes no other setting, and starts a turn that needs 45 minutes of work. The request can end after minute 30 and leave no resumption token with which to continue. The cause is the untouched server timeout of Resumable Messages requests: at its default of 60 minutes, it would only trigger well after the platform's 30-minute mark. The setting to lower is `server_timeout_minutes`, to a value from 15 to 29.